Midway through signing Anthropic's no-retention agreement, the admin of a wine-distributor ordering assistant sees an offer to connect the company's organization with another one. "We can always disconnect it later," a colleague says.

The company can't do that on its own. A platform can't undo a link between organizations by itself, so when the Verification Portal offers to link one Claude Platform organization to another, the admin should stop and ask the Anthropic account team before continuing. Linking has consequences for the **Platform Zero Data Retention terms**. Accepting in one linked organization can also turn on zero data retention (ZDR) in the others, while organizations that aren't linked each need their own acceptance. A company that offers ZDR from more than one organization separates eligible traffic from other traffic in all of them before it accepts.